# Why an identical response can earn a different verdict on day two

Verdicts in the daily Security posture check depend on two inputs: an entry from the Security posture endpoint, and the newest attestation activity that your SIEM stored for that control from the Compliance API Activity Feed. A verdict can therefore move while the response holds still.

Take an organization on your first run for it. Two controls are settled quickly. `allowed_invite_domains` has nothing stored, a `null` `attestation`, and the status `descriptive`, so set-aside rule S4 removes it from comparison. `directory_sync_enabled` is a Match under row 1 of the decision table: its stored activity is `attested` with `accepted_risk`, and the response shows `failed_check_accepted_risk`, `in_force`, and an `attested_at` equal to the activity's `created_at`.

The third control, `oauth_conditional_access`, has an `attestation` in `state` `review_due` and no stored activity. That is row 10, Look into. A first run stores a placeholder for it right away, without review.

The placeholder is made from the response entry and carries a mark saying that no activity backs it. The decision table reads it as though it were an `attested` activity at the entry's `attested_at`, with a value that pairs with its `status` where such a value exists. Each run that shows the attestation updates the placeholder's `status` and `state`.

On run 2 the endpoint's answer is unchanged, yet the stored side is no longer empty. An `attested` activity with a matching time and `state` `review_due` is what row 5 describes, and its verdict is Expected. The attestation is not in effect, so you act once on `review_due`.